The `/pdf-viewer:sign` command of Anthropic's PDF Viewer plugin, which places a signature image on a document, opens the PDF with the `display_pdf` tool or reuses an existing `viewUUID`, the identifier of a viewer that is already open. It then has Claude check the returned `formFields` for signature-type fields. Such fields include the page and the bounding-box coordinates, which show where a signature belongs.